**Q: Can someone show me how a tunneled connector URL in claude.ai breaks down? I can't tell which piece comes from where.**

Take this example for a Claude Enterprise MCP tunnel:

```
https://docs.abc123.tunnel.anthropic.com/mcp
```

- `abc123.tunnel.anthropic.com` is the tunnel domain. Each tunnel has its own.
- `docs` is the route name. A route points to one Model Context Protocol (MCP) server's internal URL, you pick its name, and the name becomes a subdomain of the tunnel domain.
- `/mcp` is the path on the MCP server.

On the same tunnel, a route named `tickets` to a server whose path is also `/mcp` would be added as `https://tickets.abc123.tunnel.anthropic.com/mcp`.